Receptionists at a veterinary clinic can still open past conversations with their visit-notes assistant, but each attempt to save something new comes back with a `529` error. The assistant runs on self-hosted Claude Managed Agents, installed with Docker Compose.

When the failing requests are the ones that write data, look at Docker's disk before anything else. On Docker Compose, the session volumes, which hold each session's files, sit on the same disk as the database, so files written by agents can use up the space that the database needs. On Linux, one way to check is:

```bash
df -h
```

Run the check right away, because PostgreSQL can stop within minutes on a full disk. If the output shows free space, the disk isn't the cause. The server might be under load, and the clinic's app should retry the request.